**One feature difference between Haiku 4.5 and 5.5 for web tasks**

*My manager asked whether upgrading from Claude Haiku 4.5 gains us any capability, or only migration work. Our agent mostly needs to operate on websites.*

For that workload, the upgrade adds a tool. Claude Haiku 5.5 (`claude-haiku-5-5` on the Claude API) supports the browser use tool, identified as `browser_toolset_20260801`, which is meant for tasks inside webpages. Claude Haiku 4.5 doesn't support it, so staying on the older model rules that tool out. Take care not to confuse it with `computer_toolset_20260801`, the similarly named toolset through which Claude Haiku 5.5 supports computer use. When the work happens within a webpage, the browser use tool is the one intended for it.